**Testing a few times and tweaking**

Testing a few times and tweaking is the middle option after drafting a prompt for Claude. The developer runs the prompt several times and adjusts it to handle a corner case or two. This is better than testing only once. Its limit is that users will often still do very unexpected things that the developer has not considered, and the tweaks do not cover those.